Prompt caching and Agent Skills meet in the system prompt of a Claude Messages API request. Skills are folders of instructions, scripts and resources, and the ones you name in the request's `container` parameter are rendered into the system prompt in a fixed order. Because that rendering is predictable, two requests that carry an identical Skills list produce an identical cacheable prefix. For the best caching performance, hold the list steady from one request to the next: the same Skills, written in the same order.